**Do I always have to configure extra directory access for Claude Code in a big repo? And is there a separate feature for reaching a second repository?**

You don't always need it, and there is no separate feature. Granting Claude Code access to extra directories matters in two situations: you launch it from a subdirectory, or your task spans more than one checkout. If you launch from the repository root of a single large tree, Claude already has access to every file, so there is nothing to grant.

For the cases that do need it, one mechanism covers both a sibling package in a monorepo and a repository checked out separately. Add the directory with the `additionalDirectories` setting, the `--add-dir` launch flag, or the `/add-dir` command.